Webhook subscriptions in Claude Managed Agents let an application learn about major state changes, such as a session going idle or terminating, without polling. Each event carries a `type` and an `id`, and the application fetches the full object with a `GET` call. The feature's release status is beta, and that status is the same on every model. It is beta with `claude-haiku-4-5-20251001`, beta with `claude-opus-4-8` and beta with `claude-fable-5-2`; none of the models offers it at general availability.